Submitting work to an official Model Context Protocol (MCP) extension repository licenses it to the Linux Foundation and specification recipients. They may reproduce, distribute, sublicense, publicly display, publicly perform and prepare derivative works of it, and may make, have made, use, sell, offer to sell, import and otherwise transfer implementations. The license is irrevocable, perpetual, worldwide, non-exclusive, no-charge and royalty-free. Submitters affirm legal authority to grant this, and original authorship or sufficient rights. No further patent, trademark, copyright or other intellectual property rights pass, even by implication, waiver or estoppel. SEP-2133 (created 2025-01-21) names this the contributor license grant.